**Q: I've got a login on anthropic.skilljar.com and another on anthropic-partners.skilljar.com. I assumed both rolled into Claude Academy. Which one actually did, and can support combine them?**

Neither one moves to Claude Academy, Anthropic's free learning site, by itself, and the two can't be merged. The anthropic.skilljar.com history has to be imported by you: sign in to Academy with a Claude account that uses the same email address as that Skilljar account, then run the import before the old site closes in early December.

Your anthropic-partners.skilljar.com account is a different case. That is the partner training site, and the closure of anthropic.skilljar.com has no effect on it, so the account there carries on as it is.